**New to this: once the Claude Code sandbox is on, is everything in the session contained by it?**

No. The sandbox covers only the shell commands that Claude runs. Hooks, which are scripts Claude Code runs around Claude's actions, execute outside it, and so do local MCP servers. An admin restricts those separately in managed settings, using hook settings such as `allowManagedHooksOnly` and MCP settings such as `allowedMcpServers` with `allowManagedMcpServersOnly`.

The person at the keyboard isn't contained either. An engineer can type a command at the `!` prompt, and it runs outside the sandbox with the same access they would have in any terminal outside Claude Code.